**Checking that an uploaded custom skill works**

A realistic prompt with sample data is how the Claude Cookbook's October 15, 2025 tutorial tries out a newly uploaded custom skill. Its financial ratio test supplies figures such as revenue of $1,000M, total assets of $2,000M and a share price of $50, covering income statement, balance sheet and market data, then requests ratios and analysis. To read Claude's answer in Python, it checks each block's type and outputs `content.text` only where `content.type == "text"`. The skill under test is the Financial Ratio Analyzer.

```python
for content in response.content:  # response from client.beta.messages.create
    if content.type == "text":
        print(content.text)
```